**Does the ClinicalTrials.gov connector only return trials, or people too?**

*I've used Claude's ClinicalTrials.gov connector for study searches for a while. I figured it couldn't tell me who is actually running immunotherapy trials, so I've been compiling investigator names separately while drafting our protocol. Is that right?*

That separate list may be unnecessary, because the connector can locate investigators in a therapeutic area as part of protocol design work. A prompt such as this does it:

```
Find principal investigators at academic medical centers conducting immunotherapy trials
```

The connector includes a `search_investigators` tool for this purpose. It identifies principal investigators and research sites and returns names, roles, institutional affiliations, facility locations, and the associated trial information, which supports site selection and investigator verification.